**Is it just "always ask" or "never ask"?**

*I figured tool approval in Claude Managed Agents was binary: a human confirms, or the call simply runs. Is there a third option?*

There is. The `permission_policy` field, set on an entry in the `configs` array of `agent_toolset_20260401`, selects among three ways of handling that tool's calls:

1. The calls run without confirmation.
2. The calls require confirmation.
3. The calls go to the server, which evaluates each one.

Because the field lives on the config entry, it applies to the tool that the entry names, so `write` and `glob` can be treated differently within one agent. In the SDKs, Java and PHP spell the field `permissionPolicy`, and C# and Go spell it `PermissionPolicy`. Claude Managed Agents is a beta feature (header `managed-agents-2026-04-01`).